A team that runs Claude on Vertex, or through a Foundry deployment hosted on Azure, should pick `WebSearchTool20250305` when it adds web search with the Anthropic Java SDK. Older models need that same class. Outside those cases, a request to Claude 4.6 or a later model, including Fable and Mythos, can have web search with dynamic filtering by using `WebSearchTool20260318` from the package `com.anthropic.models.messages`. Web search is not a beta feature in Java, so the request goes through `client.messages()`.